Teams across CVS Health can build agents with no need for an administrator to set up each one manually, Anthropic reported on December 8, 2026. This follows from a setup that CVS Health placed in its supported reference architecture, in which agents built on Claude Managed Agents connect to the company's internal MCP servers. The connection relies on Workload Authorization Grant (WAG), an open OAuth-based standard that gives agents a traceable identity and scoped access.